While reviewing a teammate's pull request, Sofia finds two new tools in their MCP server for a recipe-management app: one looks up recipes and one deletes them. Nothing in either definition tells Claude or a user which one is safe to run for a quick look. Her teammate marked only the delete tool, assuming the lookup needed no label.

In the Model Context Protocol (MCP), the open standard behind Claude's connectors, all tools must declare both of two annotations, called tool hints:

* `readOnlyHint`: the tool only reads data
* `destructiveHint`: the tool can modify or delete data

Claude and users read these hints to understand what actions a tool can take. Sofia asks for both annotations on both tools, declared so that the lookup is shown to only read data and the delete tool is shown to modify or delete it.